A partner at a small investment shop has more documents to review than the team can read and nobody on staff who writes software. She wants to know whether a firm her size can do the kind of analysis that big institutions do.

BlueFlame AI addresses this situation. Anthropic's BlueFlame case study lists it as a small financial services company located in North America and a customer of the Claude Platform. BlueFlame uses Claude to give small investment teams enterprise-grade analytical capabilities. According to the case study, lean teams can use it to analyze vast document sets and uncover insights at institutional scale, without needing in-house technical expertise. That last condition matters for the partner, since the case study notes that BlueFlame's clients often have no development team of their own.